**I assumed that if my settings were invalid, the whole Claude Tag channel setup would roll back. Is that right?**

No. The beta Claude API request `POST /v1/organizations/claude_tag/slack_channels` accepts an optional `settings` object with `enabled`, `environment_id`, `guest_policy`, `instructions`, `model` and `reply_mode`, and applies it the way Update Slack Channel applies settings. Setting the channel up and applying `settings` are two separate steps, however. If the second step is refused, the response you receive is that refusal, but the Slack channel stays set up with every setting unset. The error's `details.slack_channel_id` holds the channel's identifier, so your error handler can read it there and know which channel now exists.